**Q: Migration checklist time: cloud environment to self-hosted sandbox. Which security settings stop doing their job after the move?**

Two stand out in Claude Managed Agents (beta). The first is network control. The `limited` networking guidance, where you list permitted hosts in `allowed_hosts`, applies to cloud environments. For a self-hosted sandbox, you recreate equivalent limits on its traffic in your own firewall.

The second is credentials. Environment variable credentials, the vault secrets that sandbox code sees only as placeholders, are not available with self-hosted sandboxes, so any agent that depends on them needs a different plan.

Note two gaps as well: your firewall doesn't limit the agent's MCP servers or the web tools, so review the servers and set the web tools' domain lists.